The manager of a neighborhood café wants to know whether any new complaints have appeared online. Her Yelp reviews were read from the public web page rather than from an exported file.

Public review pages paginate, truncate and reorder, so a report built on the first page can look like the whole picture while new complaints sit on page two. The review-reputation skill in Anthropic's Small Business plugin tells Claude to label such a web scrape as partial. A bare "Yelp reviews: 6" is the skill's example of what to avoid. The good version reads:

> Yelp (web, partial): 6 — page shows most recent only

Claude is then told to ask the owner for an export, and to ask once. According to the skill's gotchas file, the export takes the owner two minutes and fixes every run afterward.